**More capacity for documents in a Claude project**

People who keep their working documents in a Claude project sometimes need room for more material in the project's knowledge base, the collection of files uploaded for Claude to reference. Claude projects have a mode for this need, one that expands the project's knowledge capacity. Its name is Retrieval Augmented Generation mode, usually shortened to RAG mode.